Amara coordinates events for a trade association whose chapters run webinars under Zoom sub accounts. She needs a tool to sign up a batch of members, swap speakers and see afterwards who failed to show.

The Zoom plugin for Claude in anthropics/knowledge-work-plugins documents Zoom's classic OAuth scopes, the named permissions an app requests. Its entry for `webinar:master` ("View and manage sub account's user webinars") includes the attendee side: Add a webinar registrant, Get a webinar registrant, List webinar registrants, Delete a webinar registrant, Update registrant's status and Perform batch registration. Sign-up forms are covered by List registration questions and Update registration questions, and no-shows by Get webinar absentees. For speakers, it lists Add panelists, List panelists, Remove a panelist and Remove all panelists.